**Backward Compatibility and Security Implications in an MCP SEP**

Backward Compatibility and Security Implications are sections of a Model Context Protocol (MCP) Specification Enhancement Proposal (SEP). Backward Compatibility is mandatory whenever the SEP introduces an incompatibility, and it must state the severity of the incompatibility and the migration path. Security Implications are stated explicitly in the SEP, including in the case where there are none.